A team that deploys the same agent on Amazon Bedrock and on Microsoft Foundry (hosted on Azure) needs a model that both support for progress updates, the beta status notes between tool calls. Amazon Bedrock offers Claude Fable 5.1, Mythos 5.1, Fable 5, Opus 5.5 and Sonnet 5.5. Azure hosting offers Claude Opus 5.5, Sonnet 5.6 and Sonnet 5.5. The overlap is Claude Opus 5.5 and Claude Sonnet 5.5, and that pair also has the Messages API beta on each of the other platforms that carry progress updates.